**Q: We already use the Operations Command Center dashboard from Claude for Manufacturing. I assume the shorter morning-plant-pulse page supersedes it, so should we just overwrite the old one?**

Keep both. The short Operations page is a second page, not a replacement. The Operations Command Center dashboard, described in `operations-dashboard.md`, stays exactly as it is: one per site, updated in place, with its trend panel. The short page follows a different pattern. It is one HTML file per production day, named `operations-short-<site>-<day>.html` and written beside the figures. Its footer states the relationship directly: "The full Operations page is separate; keep both." The short page never tells anyone to save over the full page.